The Claude Cowork built-in browser (inside the Claude Desktop app) and Claude in Chrome (the extension for a user's own Chrome browser) run the same safety layers. These are a blocklist for high-risk sites and safety checks on every action. The automated checks can see the latest screenshot, and Anthropic can keep a copy of that screenshot in its record of the check.